**I always figured Claude Code's "No such tool available" error was a dead end that only repeats the bad name. Does it ever explain why the tool is missing?**

It does when Claude Code can tell the cause. In that case Claude Code adds a sentence after the tool name, and the sentence either gives the reason or names the tool to call instead. Here is a call that used the wrong capitalization:

```text
Error: No such tool available: read. Tool names are case-sensitive: call Read instead.
```

Without a known cause, the error ends at the name, as in `Error: No such tool available: <tool name>`. Claude receives either form as the tool call's result, and the turn continues.